**The Agent Skill eval iteration loop**

The iteration loop improves an Agent Skill through repeated rounds of evaluation:

1. Give the eval signals (failed assertions, human feedback, execution transcripts) and the current `SKILL.md` to an LLM and ask it to propose improvements.
2. Review and apply the changes.
3. Rerun all test cases in a new `iteration-<N+1>/` directory.
4. Grade and aggregate the new results.
5. Review with a human, then repeat.

Each pass keeps its results in its own directory within the eval workspace.